**How to use the built-in browser in Claude Cowork**

Claude Cowork, Anthropic's product for delegating tasks to Claude, includes its own browser for web work. These steps cover getting it working.

1. **Confirm that you have access.** The built-in browser is available in the Cowork desktop app on Pro, Max, Ultra and Team plans. Enterprise admins manage it in Organization settings → Cowork.

2. **Skip the installer.** No installation is needed for the browser.

3. **Describe the result you want.** Cowork is meant to be told what you need, not how to get it. Claude opens a browser when the task requires opening a site, reading a page or filling a form, and it takes over your screen only when it has to.

4. **Look in the side panel.** The browser appears in the Cowork side panel instead of in your own browser, which lets you keep working. It stays separate from your browser, your logins and your tabs.

5. **Choose how to stay signed in.** One option is to sign in once for every session. The other is to import cookies from your own browser, and support for that depends on the operating system:
   - macOS: Chrome, Edge and Firefox
   - Windows: Firefox
   - Linux: Firefox

6. **Watch and redirect.** Claude shows every step as it goes: which files it opens, which tools it uses and what choices it makes. You can follow along from anywhere and change its direction if you need to.